**Switching our Bedrock account's retention mode for ZDR. Anything to save first in case I need to roll back?**

Write down the current mode. When you prepare an Amazon Bedrock account to offer zero data retention (ZDR) on Claude models to end customers, you change its data retention mode to `none`, and you may need to put the old value back. On the `bedrock-runtime` endpoint, this AWS CLI command shows the current mode:

```bash
aws bedrock get-account-data-retention --region us-east-1
```

The saved value matters if a later test request to a model returns a `ValidationException` about the retention mode. In that case you set the earlier mode again and contact your Anthropic account team. The retention step is done in each AWS region that you use, so note the mode in each one.